**`APIStatusException`, `APIConnectionException` and `APIException` in PHP**

`APIStatusException` is the Anthropic PHP SDK's class for every error response from the Claude API, and it also represents an error event that arrives in a stream. `APIConnectionException` covers a client timeout or a connection that fails before any response arrives. `APIException` catches both groups, with one gap: a connection that drops partway through a stream isn't caught by it. The three classes live in `Anthropic\Core\Exceptions`.

```php
use Anthropic\Core\Exceptions\APIConnectionException;
use Anthropic\Core\Exceptions\APIStatusException;

try {
    // call the Claude API
} catch (APIStatusException $e) {
    // error response or stream error event
} catch (APIConnectionException $e) {
    // connection failure before a response, or client timeout
}
```